Priya looks after IT for a small accounting firm. She changed a setting for the firm's AI assistant in Excel, uploaded the new file to the admin portal, saw no error, and now wants to know why nothing happened.

The file she uploaded is the manifest, the XML that carries the Claude Office add-in's configuration. According to the `claude-for-msft-365-install` plugin in Anthropic's `anthropics/financial-services` repository, Microsoft 365 Admin Center caches a manifest by the combination of its `<Id>` and its `<Version>`. Priya kept both values the same, so the Admin Center treated her upload as something it already had and ignored it silently, without any message.

To get her change picked up, she opens `manifest.xml`, raises the fourth segment of `<Version>` above the value she last deployed, and uploads the file again.